**Q: Can Claude Code telemetry tell me which plugin a skill came from when it fires?**

Yes, through the OpenTelemetry event `claude_code.skill_activated`. It records which skills activate, and for skills that belong to a plugin it carries the attributes `plugin.name` and `marketplace.name`, which identify the owner.

There is a catch for plugins that are neither built in nor from an official-tier marketplace, a group that includes your organization's own marketplace. By default the event leaves out both attributes for those plugins and reports `skill.name` as `custom_skill`. Set the environment variable `OTEL_LOG_TOOL_DETAILS` to `1` on the machines that export telemetry, and `skill_activated` carries real names.